**Q: TypeScript Agent SDK. Passed a plugin in options, no idea if it was picked up. How do I check?**

Read the system initialization message, where successfully loaded plugins appear. It is the message whose `type` is `"system"` and whose `subtype` is `"init"`:

```typescript
import { query } from "@anthropic-ai/claude-agent-sdk";

for await (const message of query({
  prompt: "Hello",
  options: { plugins: [{ type: "local", path: "./my-plugin" }] }
})) {
  if (message.type === "system" && message.subtype === "init") {
    console.log("Plugins:", message.plugins);
    console.log("Skills:", message.skills);
    console.log("Commands:", message.slash_commands);
  }
}
```

`message.plugins` lists each loaded plugin with its name and path, for example `[{ name: "my-plugin", path: "/absolute/path/to/my-plugin" }]`. The other two fields, `message.skills` and `message.slash_commands`, show the available skills and slash commands, with plugin entries prefixed by the plugin name.